**Comparison: deleting by ID and deleting in bulk with ADITUS Evo**

ADITUS Evo, an MCP connector that can be added to Claude from the Claude marketplace, connects AI assistants with the ADITUS Evo event platform. Many of the tools on its listing delete records, and their names follow two patterns. A tool with `_by_id` in its name removes a single record picked out by its identifier, and a tool ending in `_bulk` is the bulk-delete form.

| Record type | Single record | Bulk |
|---|---|---|
| Events | `delete_events_by_id` | `delete_events_bulk` |
| Exhibitors | `delete_exhibitors_by_id` | `delete_exhibitors_bulk` |
| Articles | `delete_articles_by_id` | `delete_articles_bulk` |
| Article groups | `delete_article_groups_by_id` | `delete_article_groups_bulk` |
| Selections | `delete_selections_by_id` | `delete_selections_bulk` |
| Booths | `delete_booths_by_id` | none listed |
| Access classifications | `delete_access_classifications_by_id` | none listed |
| Access timeslots | `delete_access_timeslots_by_id` | none listed |
| Exhibitor recommendations | `delete_exhibitor_recommendations_by_id` | none listed |
| Matching configurations for exhibitor recommendations | `delete_exhibitor_recommendation_matching_configurations_by_id` | none listed |
| Ticket badge layouts | none listed | `delete_ticket_badge_layouts_bulk` |

Five record types appear in both columns: events, exhibitors, articles, article groups and selections. Booths, access classifications and access timeslots are listed with a by-ID tool alone. The same is true of exhibitor recommendations and of their matching configurations, which have one tool each. Ticket badge layouts are the reverse case, since the listing shows a bulk tool for them and no single-record one. That makes six bulk-delete tools in all on the ADITUS Evo listing.